**Do wasted first tries eat the savings?**

A ticketing company's Claude API agent upgrades dependencies across hundreds of small services, each with a test suite. An engineer suggests attempting every upgrade cheaply and retrying only those whose tests fail. Her manager objects that paying twice for failures will cancel any gain.

Anthropic measured this pattern, re-running failures at higher effort, where effort (`output_config.effort`, on models that expose it) scales thinking and tool-call depth. In its coding runs, starting everything at a low setting and escalating only the failures cost a little over half as much as running everything at the higher setting. That figure already counts the failed cheap attempts. Pass rate held level with the higher setting or slightly beat it.

The numbers are directional, so the company should confirm them on its own services. The saving is the reason to adopt the pattern, and test-run cost and doubled wall-clock time on failures still need pricing in.